Model ID prefixes such as `global`, `au`, and `jp` select the endpoint type for a Claude request on Amazon Bedrock (`bedrock-runtime`). The `global` prefix means the global endpoint, which routes dynamically for maximum availability. Every other prefix means a regional endpoint, which guarantees data routing through specific geographic regions and is named for its geography: `au` stands for Australia and `jp` for Japan. Models differ in which endpoint types they offer.